**Arguments of `sessions.resources.update` in Python**

`client.beta.sessions.resources.update` replaces the GitHub token on a repository mounted in a Claude Managed Agents (beta) session, with no new session required. It receives the repository's resource ID as the positional argument. The session ID goes in the `session_id` keyword, and the replacement token goes in `authorization_token`. Below, `repo_resource_id` holds the resource ID and `session` is the running session.

```python
client.beta.sessions.resources.update(
    repo_resource_id,
    session_id=session.id,
    authorization_token="ghp_your_new_github_token",
)
```